A speech researcher wants to feed sound from Zoom calls into an analysis tool that reads PCM. The settings she inherited are bare numbers, and she needs to know which number selects which format.

The SDK Quickstart in the partner-built Zoom plugin (anthropics/knowledge-work-plugins repository) lists the audio options for the `@zoom/rtms` SDK, which receives Zoom RTMS media. These values are passed to `client.setAudioParams` before joining. `contentType` is 1 for RTP or 2 for RAW_AUDIO. `codec` is 1 for L16 (PCM), 2 for G.711, 3 for G.722 or 4 for OPUS. OPUS is the default, so getting PCM means setting `codec` to 1 explicitly. Stereo is available only with OPUS, so her L16 audio uses `channel: 1`, which is mono. Her edited lines read:

```javascript
contentType: 2,    // RAW_AUDIO
codec: 1,          // L16 (PCM)
channel: 1,        // Mono
```